Devon maintains a mobile app and normally reviews earlier Claude Code turns with his screen reader's review commands. He runs `claude attach` to check on a background session and finds that he can't scroll back through the terminal's history the way he usually does.

Claude Code's screen reader mode, turned on for example with `claude --ax-screen-reader`, ordinarily prints scrolling text and leaves it in the terminal's scrollback. Attached background sessions are the exception. Attaching with `claude attach`, or from agent view, enters the terminal's alternate screen, and that screen has no native scrollback. This is how other attached sessions behave too, and it isn't adapted for screen reader mode.

Devon therefore shouldn't count on native terminal scrollback while attached. To get back out, he presses Left Arrow on an empty prompt, or Ctrl+Z if a dialog has focus.